A contractor maintaining a retailer's Android app needs to attach his native handlers to an embedded Zoom virtual agent page, but he is unsure when the page's object is available to attach to. The Android virtual-agent example in the Zoom plugin (in Anthropic's knowledge-work-plugins repository) ties this step to an event. Its Kotlin function `injectJavaScriptFunction()` builds a `javascript:` string and runs it with `webView.loadUrl(js)`. The script waits for the `zoomCampaignSdk:ready` window event, then assigns `window.zoomCampaignSdk.native` only if `window.zoomCampaignSdk` exists.

```kotlin
private fun injectJavaScriptFunction() {
    val js = """
        javascript: window.addEventListener('zoomCampaignSdk:ready', () => {
            if (window.zoomCampaignSdk) {
                window.zoomCampaignSdk.native = {
                    exitHandler: { handle: function() { AndroidExit.handleExit(); } },
                    commonHandler: { handle: function(e) { AndroidCommon.handleCommon(JSON.stringify(e)); } }
                };
            }
        });
    """.trimIndent()
    webView.loadUrl(js)
}
```

The event listener controls the timing, and the `if` check skips the assignment when the object is missing.